A team may want Claude to file tasks in Linear, Asana, or JIRA according to its conventions, format meeting notes its own way, follow its email templates, apply its brand style, or run its data analysis workflow. An individual may want personal workflows automated and Claude matched to their work style. Both can package such domain-specific procedures in a folder that Claude loads when relevant, which is called a custom skill.